`BetaGoogleManagedCMEKRegionActive` is the `active` region status for a customer-managed encryption key in the Claude API's beta Google-managed data controls for Claude on Google Cloud's Agent Platform. Its `error` says why Google Cloud KMS refused the region's latest use of the key. A `null` there means no refusal to report, and it does not mean that the key works. `last_checked_at` is when the region last got a successful KMS answer for the key, or `null` with none to report. `validated_at` is when the status last became `active`. Both timestamps use RFC 3339 format.